`action`, part of the Rootly plugin for Claude, manages incident action items from the terminal and is meant for capturing follow-ups. It has two subcommands. The default, `list`, shows the user's open action items. The second creates an action item on an incident and takes the incident and a quoted summary:

```
add <incident> "<summary>"
```